`read_only` can become `true` on a credential that you added yourself with `POST /credentials` in the Claude Tag API (beta, Claude Enterprise organizations only). A change that someone makes to that Bundle credential in claude.ai can make it read-only. From then on, the API can't rotate its secret, because rotation is an update and updates to a read-only credential return `400` with `credential_read_only`. Reading the credential through the API keeps working, and further changes happen in claude.ai.